A researcher choosing a project needs different literature at different stages. Early on, the questions concern generality, precedents and competition; next come technical feasibility, biological evidence and benchmarks; then field exemplars, evaluation frameworks and further benchmarks. Later searches cover successful parameter choices and cautionary tales, then productive pivots and upgrade examples, and finally communication models and comprehensive references. These six PubMed search points map to Skills 1 (Ideation), 2 (Risk), 3 (Impact), 4 (Parameters), 6 (Adversity) and 8 (Integration) in Skill 9, the Meta-Framework of the scientific-problem-selection skill in the bio-research plugin of Anthropic's knowledge-work-plugins repository.